**`sandbox.excludedCommands`**

The `sandbox.excludedCommands` setting in Claude Code holds patterns for commands that may run outside the Bash sandbox, the confinement that normally restricts where Claude's shell commands write and which hosts (websites or servers) they reach. A command that matches one of these patterns can run unsandboxed. It then has the same access to files and hosts as the user running Claude Code. Because of that reach, each pattern should be kept narrow.